The four competencies of the 4D Framework for AI Fluency are Delegation, Description, Discernment, and Diligence, and most real tasks involve more than one of them. A single task might call for communicating needs clearly to AI (Description) and also evaluating the output before acting on it (Discernment). Claude Academy's AI Fluency for Builders course reminds learners of this overlap when they write down which competencies apply to a task.